A school librarian wants a chart of loans per shelf category. Some names are short, like "Poetry", while others run to five or six words, and past charts came out with slanted, hard-to-read text along the bottom.

Two defaults in the graphing skill of the claude-tag-data-viz plugin (GitHub repository anthropics/claude-tag-plugins) cover this. The first is to rotate x labels only when they would otherwise collide, so short labels stay horizontal. The second is that long category names read better on a horizontal bar chart. For a list of brief names with room to spare, Claude leaves the labels flat. For her longer names, the skill points Claude to horizontal bars, where each name sits beside its bar. Both are defaults, and the skill allows departing from them when the data argues for it.